**Q: People keep calling Claude "generative AI." Isn't that just a marketing label for the same analytics software we've had for years?**

It names a real difference. Generative AI creates new content, while other types of AI only analyze data that already exists. Large language models like Claude belong to the generative category.

For a small business, the distinction shows up in the output. If you ask Claude to explain your service to a customer who has never heard of it, Claude writes that explanation as new text. It is producing something that was not there before, which goes beyond examining existing records. That ability to create, and not merely analyze, is the trait that separates generative AI from the other kinds.